A solo developer wants an automated worker that summarizes freight quotes each morning. Before she clears an afternoon for it, she wants to know what the whole build will involve and in what order.

Anthropic's launch-your-agent skill for Claude Code, which helps a technical founder build on Claude Managed Agents, sets out that order in its interview reference, `references/interview.md`. The principle is "v0 first, upgrades after": the first version is launched, and anything bigger is planned as a later version. There are six steps:

1. Light open and interview.
2. Stage.
3. Launch v0.
4. Work while it runs.
5. Grade and iterate.
6. Make it theirs.

She starts the flow by running Claude Code inside the cloned repository and typing `/launch-your-agent`. Ideas that don't belong in v0 go into `NEXT-DIRECTIONS.md` as numbered later versions, such as v1 and v2.